Different research needs map to different Claude for Legal connectors. Patent drafting and prosecution in `corporate-legal` and `ip-legal` goes through Solve Intelligence; case law research and summarization in `law-student`, `ip-legal` and `legal-clinic` goes through Descrybe; state court dockets and motions in `litigation-legal` come from Trellis. All three require a customer subscription. Federal dockets and opinions, used by `law-student`, `litigation-legal`, `ip-legal` and `legal-clinic`, come from a public connector whose API key is optional: CourtListener.